**Missing account metadata on early Claude Code telemetry events**

Early telemetry events from Claude Code could go out without account metadata because of a race condition. Release 2.1.51 (February 24, 2026) removed that race by giving SDK callers a synchronous way to supply account info. The mechanism was a set of three environment variables, one each for the account UUID, the user's email and the organization UUID: `CLAUDE_CODE_ACCOUNT_UUID`, `CLAUDE_CODE_USER_EMAIL` and `CLAUDE_CODE_ORGANIZATION_UUID`.